**Practice problem: two clusters of errors in a Claude ticket classifier**

**Setup.** A hypothetical team routes support tickets through the Claude API with `claude-haiku-5-5`, which labels each ticket with an intent (the category of the customer's request). The team adopted an example pair of thresholds: 95 percent accuracy out of 100 tests, and a cost per classification that averages 50 percent lower across those 100 tests than the current routing method. Its run shows 89 correct labels and a 58 percent average cost reduction. Six misses come from angry customers, and five come from tickets that raise several issues.

**Questions**

1. Does the router pass?
2. What prompt change addresses the six angry tickets?
3. What prompt change addresses the five multi-issue tickets?
4. Would fully fixing one cluster be enough?

**Answers**

1. It clears the cost threshold, since 58 exceeds 50, but 89 percent accuracy falls short of 95.
2. Faced with a dissatisfied customer, Claude might attend to the emotion ahead of the underlying problem. The prompt should direct Claude on when to prioritize sentiment or not, for example: "Ignore all customer emotions. Focus only on analyzing the intent of the customer's request and what information the customer might be asking for."
3. Several issues in one interaction can make the primary concern hard for Claude to identify. The prompt should clarify the prioritization of intents, for instance by stating that this team ranks a failed payment above a product question. Claude can then rank the intents it extracts and select the primary one.
4. It depends on the cluster. Correcting all six emotional tickets gives 95 of 100, which meets the threshold exactly. Correcting only the five multi-issue tickets gives 94, which does not. Either way, the team should rerun all 100 tests and check both thresholds again.